Make the edit yourself or pass it to Claude Code: that is the choice an administrator has when applying a risk detection fix to a Claude Managed Agents agent. Passing it along means sending Claude Code the prompt offered under **Fix with Claude Code**. An administrator who would rather change the flagged agent directly clicks **Open agent**. In both cases, sessions that already exist retain their original tools and need a separate update.